**Managed settings inside `claude plugin eval`**

Managed settings are Claude Code settings that an administrator deploys to a machine. Their restrictions still apply inside a `claude plugin eval` run (Claude Code v2.1.269 or later), even though each run uses a temporary configuration and skips personal and project configuration files. As a result, a suite run on a managed machine can produce results that differ from those on an unmanaged machine by that policy.